Halfway through linking a museum audio-guide script writer to Claude, a developer finds that the job stalls on things other teams control. A checklist would have caught them earlier.

Federating Idira Secure Workload Access (SWA), Idira's SPIFFE implementation, to the Claude API through Workload Identity Federation has these prerequisites:

- An SWA trust domain containing a node group that assigns the script writer a SPIFFE ID, its workload identity.
- The SWA Agent, running on the host where the workload runs.
- Permission in the Claude Console to create three kinds of resource: service accounts, federation issuers, and federation rules.

One setting belongs on the same list. The trust domain's `jwt.token_ttl` must be `3600` seconds or lower, since Anthropic by default rejects JWT-SVIDs (SWA's short-lived identity tokens) with a longer lifetime.